A person who wants Claude to write out sheet music and then play it, with a visual component alongside, can find a plugin for that purpose in the Claude marketplace. The user makes the request to Claude, and according to the marketplace listing, the result is music that is both generated and played. The plugin is named Play Sheet Music, and its listing is at claude.com/marketplace/plugins/play-sheet-music.